**Q: I maintain the list of `anthropic-beta` values our gateway lets through for Claude Desktop. Besides the per-turn control one, is there anything else to add for Claude Sonnet 5.5?**

Yes, two thinking values. In Claude Desktop 20.24353.0 or later, sessions on newer models such as Claude Sonnet 5.5 can also send these in the `anthropic-beta` header:

* `thinking-token-count-2026-05-13`
* `thinking-display-updates-2026-08-18`

These are the same Claude Desktop on 3P (third-party deployments) sessions that send `per-turn-control-2026-07-01`, which begins in version 19.28495.1 and is sent unless `toolSearchEnabled` is `false`. That covers most LLM gateway deployments as well as the deployments where MCP tool search is off by default. With tool search on, sessions also send `tool-search-tool-2025-10-19`.